Which outside identities may obtain a token? Lena, a release manager at a publishing firm, edited one condition for her GitHub Actions jobs and wants to see everything the rule now checks.

The reply from the Claude API's Update Federation Rule endpoint includes the rule's `match` object. The example response shows three strings and one map of names to strings, with placeholder values:

```json
{
  "match": {
    "audience": "audience",
    "claims": {
      "foo": "string"
    },
    "condition": "condition",
    "subject_prefix": "subject_prefix"
  }
}
```

All populated matcher fields must pass. Sending `match` replaces the whole object, so Lena includes every matcher she wants to keep. GitHub Actions is a well-known shared issuer, so the match must constrain tenant identity, for example with a subject prefix such as `repo:YOUR_ORG/...`; this is re-checked on every update. She needs an `org:admin` OAuth access token, as Admin API keys are not accepted.